The Conviso MCP Server exposes the Conviso Platform to Model Context Protocol (MCP) clients, and its Claude marketplace listing names the tools it offers. Five of them concern companies, issues and vulnerabilities:

```
get_companies
get_company_info
get_issue
get_issues
get_top_vulnerabilities
```

Two names refer to companies and two to issues, the latter in a singular and a plural form. The fifth refers to top vulnerabilities.